**A second private CA joins the first**

One MCP server on a Claude Enterprise tunnel already relies on a private certificate authority (CA) from a bundle mounted in the proxy's container. A new `https://` route now targets a server signed by a different private CA, which was never added to the proxy's image. Put the new CA in the bundle and leave the earlier one in place, since all routes share the proxy settings. The setting that has to point at this mounted bundle is `upstream.tls.ca_file`.